**The message names the MCP server, and the request says how to reach it (Python)**

No address or credential appears in the system message that adds an MCP connector server to a running Claude conversation (beta, Messages API). Its `tool_addition` block says only `"mcp_server_name": "calendar"`. Adding a server this way also leaves the MCP connector's data retention terms in force for the request. The URL and authorization token behind that name are supplied separately, in the request's `mcp_servers` list, shown here as a Python SDK argument:

```python
mcp_servers=[
    {
        "type": "url",
        "url": "https://mcp.example.com/calendar",
        "name": "calendar",
        "authorization_token": "YOUR_TOKEN",
    },
],
```